**First time with the Connect workload wizard. Any field I could click past by mistake?**

*Hi! I'm onboarding an AKS app to the Claude API and tend to hit Next too fast.*

Watch the **Token issuer** selector. It starts on v1, a default that serves tenants whose existing app registrations emit v1.0 tokens. If your setup issues v2.0 tokens, switch it to **v2.0 (login.microsoftonline.com)**.

To get there, open `platform.claude.com/keys/workload-identity` in the Claude Console, click **Connect workload**, and select the **Microsoft Entra** tile. The wizard then takes you through three tasks and creates the resources for you: registering the issuer (your Entra tenant), creating a service account, and creating a federation rule that matches the token's claims.